One Python program can run on a laptop and on GKE against Claude Models on Google Cloud (Anthropic managed) with the same constructor:

```python
from anthropic import AnthropicGoogleCloud

client = AnthropicGoogleCloud()
```

Locally, the developer first runs `gcloud auth application-default login`. On GKE, Cloud Run, or Compute Engine, the workload's attached service account is used automatically. A key file named by `GOOGLE_APPLICATION_CREDENTIALS`, service account impersonation, and Workload Identity Federation work too, the last two set up as for any Google Cloud API. All of these are sources of Application Default Credentials (ADC), the mechanism the SDK client draws its token from.